The smallest configuration that declares an RBAC (role-based access control) Group with the Anthropic Terraform provider has just one argument inside its block, shown below with the sample value "Engineering":

```terraform
resource "anthropic_rbac_group" "example_rbac_group" {
  name = "Engineering"
}
```

That string is what the group is called, and it is "Not uniqueness-enforced." It is the only thing that `anthropic_rbac_group` requires, and the argument that carries it is `name`.